**Checkout, hand-off or quick answer**

Larger or more complex deals for Claude are passed to an Anthropic sales rep, who receives the full details of the conversation that the buyer has already had. That hand-off is one of three possible endings. In the other two, the buyer heads directly to checkout to purchase, or simply leaves with a quick answer to a question. These are the three outcomes that Carl Johnson, an Anthropic sales development leader, listed on September 30, 2026 for every conversation with Anthropic's buying agent.